A cloud engineer works in short bursts and wants no approval prompts, yet some days she touches live servers.

Chad Kunsman of Gusto's AIT Cloud Engineering team has similar work: endpoint investigations, log audits, connector management and doc ingestion across MCP servers, in twenty-minute bursts. In Anthropic's August 7, 2026 article, he called Claude Code's auto mode, where a classifier evaluates each action, "the better choice than bypass permissions and far faster than permission prompts." His reasons were its protection against prompt injection and its check that actions line up with what was asked.

For his most sensitive work on production infrastructure (Terraform, AWS, direct POST calls against live APIs), he switches to accept edits and verifies each tool call by hand. He weighs the time saved against how catastrophic a mistake would be. "Ultimately, you're still responsible for what happens," he said.